**Q: I sell online and have my store connected, but no accounting tool. Am I right that the Small Business plugin can pull my country and currency from the store and will only need my year end from me?**

Yes. When no ledger is connected but a storefront or point-of-sale connector is, Anthropic's smb-onboard skill tells Claude to read the shop record of whichever one is connected. For Shopify that is `get-shop-info`, which gives country and currency. For Square it is the merchant record, read via `make_api_request` (`country`, `currency`). Neither record holds a financial year end, so Claude asks for that one field alone during the interview: "When does your financial year end?" It is told not to re-ask country or currency.